**New environment dialog (Claude Desktop, Code tab)**

**New environment** creates a saved environment, an entry that records where Claude Code runs. Unless the prompt box is in the middle of the window, you reach it by opening the environment selector and selecting it at the bottom of the menu. In the dialog's **Runs on** dropdown, pick **Your computer**, **SSH** or **Cloud**. If the dialog shows tabs, pick **Local**, **SSH** or **Cloud**. An SSH environment also needs a connection and a folder on the remote machine. Finish with **Create environment** or **Add environment**.